**Echoing the assistant content back after a news search**

Asking `claude-opus-5-6` for the latest AI news with web search can use up the server-side iteration limit before the turn is complete. In the Anthropic Python SDK, the fix is to resend the user prompt plus the partial assistant content with identical tools. The trigger is the Claude Messages API stop reason `pause_turn`. This version omits a container ID and is for requests without the Resumable Messages beta.

```python
tools = [{"type": "web_search_20250305", "name": "web_search"}]
prompt = {"role": "user", "content": "Search for latest AI news"}

response = client.messages.create(
    model="claude-opus-5-6", max_tokens=4096, tools=tools, messages=[prompt]
)

if response.stop_reason == "pause_turn":
    continuation = client.messages.create(
        model="claude-opus-5-6",
        max_tokens=4096,
        messages=[prompt, {"role": "assistant", "content": response.content}],
        tools=tools,
    )
```